`admin_setup_checklist_step_delegated` is a Claude Compliance API activity type found in the feed at `GET /v1/compliance/activities`. It records that a step of the Claude Enterprise admin setup checklist was delegated to a teammate, who may be an organization member or an email address that has not joined the organization yet. The new delegation replaces any earlier delegation of the same step. The `step` string names the checklist step, for example `enable_sso` or `verify_domain`.

```
GET /v1/compliance/activities?activity_types[]=admin_setup_checklist_step_delegated
```